The legal plugin is Anthropic's Claude plugin for legal work in the GitHub repository anthropics/knowledge-work-plugins. It reviews contracts, triages NDAs, navigates compliance, assesses risk, preps for meetings and drafts templated responses. Five connectors, which link Claude to external tools, come with it: Slack, Box, Egnyte, Jira and Microsoft 365.